Kenji maintains a dozen small scripts for a newsroom, and he pastes the same geography setting into every model request. He would rather state his preference once and have requests that say nothing pick it up.

That is the job of `default_inference_geo`, a field in the `data_residency` object of the Claude API's Create Workspace request (`POST /v1/organizations/workspaces`). It is the inference geo applied when requests omit the parameter. Its values are `"global"` and `"us"`, and leaving it out gives `"global"`.

```json
{
  "name": "Newsroom Scripts",
  "data_residency": {
    "allowed_inference_geos": ["global", "us"],
    "default_inference_geo": "us"
  }
}
```

One constraint applies: the default must be a member of `allowed_inference_geos`, the Workspace's permitted geos, unless that field is `"unrestricted"`. Here `"us"` appears in the list, so the pairing is valid. A list of only `["us"]` would not be compatible with a `"global"` default.